**What lets my app get a fresh ID token for a Claude user days later, without sending them through login again?**

That's the job of a sign-in connection, part of the beta for signing in with Claude. It's the record of a lasting link between your OAuth app and one user's Claude account. Once the user has signed in with Claude and the connection exists, your app can obtain new ID tokens for them with no second sign-in. Anthropic creates this record only when the user approves offline access, the permission that lets your app keep its access.

Lasting doesn't mean permanent. Both sides can end the link: you as the app's developer, or the user, by unlinking the app.